Semgrep's organizational memory features were under development at the time of Anthropic's case study of the cybersecurity company, with the purpose of enhancing contextual security. Staff Engineer Bence Nagy explained them this way: “We’re building systems that learn from developer comments and decisions to understand non-obvious facts about a codebase.” Capturing that institutional knowledge is meant to make security assessments more intelligent over time.